**When Claude Code falls back to default model capability assumptions**

Claude Code applies default assumptions for the context window, adaptive reasoning, and the effort parameter whenever the installed version doesn't recognize the model ID in use. Two events end this state: the administrator maps the ID, or developers upgrade to a version that recognizes it. No error marks the situation. It can arise behind an LLM gateway, the organization's service for forwarding requests to a model provider, when the gateway exposes its own alias for a model, for example `prod-opus`.